# Questions about ownership and data when leaving standalone Claude Design

**Can a teammate move my project to Claude for me?**
A single project can be moved only by its owner. The owner opens it at claude.ai/design, starts the review from the pop-up or the project's banner, reads it, confirms, and keeps the tab open until the move ends. The project then shows up as an artifact on the Artifacts page in Claude. On Team and Enterprise plans, an Owner or the Primary Owner can also move the whole organization's work with "Move everything."

**Who owns a project after a bulk move?**
Usually the same person as before, and private projects stay private. If that person has left the organization, an organization owner receives it, typically the Primary Owner, and Claude shows them "Projects moved to you."

**Is it safe to delete one of those inherited artifacts and move it again?**
No. When someone else owns the artifact, as the Primary Owner does after the project's owner has left, deleting it ends any chance of moving the project again. Deleting any moved artifact also breaks its links and loses changes, comments, and sharing that existed only in Claude, and bulk moves skip it afterward.

**Does moving work with customer-managed encryption keys (CMEK)?**
Yes, for individual projects, lists, design systems, or everything. Standalone Claude Design lacks CMEK support and its data might not be encrypted under the organization's key; a moved project gets CMEK like any artifact made in Claude.

**What about zero data retention (ZDR) for Claude Code?**
An owner must turn on artifacts first, and ZDR doesn't cover them. If artifacts remain off, download projects before the standalone version closes on December 14, 2026. The same deadline applies to anything else that can't move.